Before a quarterly review, a sales director named Priya needs answers to several questions at once. Which pushback keeps coming up on her team's calls? How are reps scoring? Which deals look shaky? She also wants a short piece of a strong call that she can pass around to the team.

The Attention connector for Claude covers each of these through natural language. With it, users can query call transcripts across their team, surface objections and trends, review scorecards, analyze deal health, and create shareable snippets. Priya can phrase her requests as ordinary questions and instructions in Claude, such as asking which objections appear most across her team's transcripts or asking for a snippet to share. Her whole list maps onto those five capabilities of the Attention connector.